A freelance developer bookmarked an Anthropic example months ago that connects her client's issue tracker to a hosted AI agent. When she opens the bookmark in the anthropics/claude-cookbooks repository, the folder `managed_agents/linear` shows a short notice saying that the example has moved.

The example she wants is Linear × Claude Managed Agents, a bridge between Linear and Claude Managed Agents, Anthropic's hosted runtime for stateful, tool-using agents. It has moved out of claude-cookbooks and now lives in the Claude Quickstarts repository, anthropics/claude-quickstarts, in the folder `managed-agents/linear`:

```
https://github.com/anthropics/claude-quickstarts/tree/main/managed-agents/linear
```

One detail is easy to miss when typing the path by hand: the old folder was `managed_agents` with an underscore, while the new one is `managed-agents` with a hyphen. She should update her bookmark to the claude-quickstarts address.